# Design Note: How Bug Priority Flows From Schema to Notification

In the email-agent demo of the anthropics/claude-agent-sdk-demos repository, an action template declares its inputs in `parameterSchema`, a JSON schema, and the chat agent supplies the values when it instantiates the action. The TypeScript example `forward_bugs_to_engineering` shows how a constrained input can drive later logic.

The schema has `type: "object"` and four properties:

- `emailId`, a required string that identifies the bug report email.
- `priority`, a required string that rates the bug.
- `affectedFeature`, a required string that names the feature or component.
- `reproducible`, an optional boolean, left out of `required: ["emailId", "priority", "affectedFeature"]`.

Only `priority` has a closed set of values:

```typescript
priority: {
  type: "string",
  description: "Bug priority level",
  enum: ["P0 - Critical", "P1 - High", "P2 - Medium", "P3 - Low"]
}
```

Each value begins with a two-character code, and the handler tests that prefix when it tells the user that the forward went out:

```typescript
context.notify(`Bug report forwarded to engineering team`, {
  type: "success",
  priority: priority.startsWith("P0") || priority.startsWith("P1") ? "high" : "normal"
});
```

Two different priorities appear in this call. The bug priority is the four-level parameter, and the notification priority is a separate option that this handler sets to one of two values. "P0 - Critical" and "P1 - High" map to "high", while "P2 - Medium" and "P3 - Low" map to "normal". The notification's `type` is "success" and its text is the same at every level.

The prefix test ties the handler to the enum's wording. If an adapted template renamed its top level to "Critical" without the "P0" code, `startsWith` would no longer match and the notification would fall back to "normal", so the enum and the check need to be edited together.